**Beginner here. How does `tunnel-client` find its config and its token inside the container? I'm setting up a Claude Enterprise MCP tunnel with Docker Compose.**

Both arrive as bind-mounted files. The client's command is `connect --config=/etc/tunnel-client/config.yaml`, and `./config/tunnel-client.yaml` from your deployment directory is mounted at that path. The connect token, which an Owner creates in claude.ai, is mounted from `./data/connect-token`.

```yaml
    command: ["connect", "--config=/etc/tunnel-client/config.yaml"]
    volumes:
      - {type: bind, source: ./config/tunnel-client.yaml, target: /etc/tunnel-client/config.yaml, read_only: true, bind: {create_host_path: false}}
      - {type: bind, source: ./data/connect-token, target: /etc/tunnel-client/connect-token, read_only: true, bind: {create_host_path: false}}
```

The mounts of `mcp-proxy`, the stack's proxy, use the same long form: `type: bind`, `read_only: true` and `create_host_path: false`.